Sign-ins, MCP (Model Context Protocol) connections, and plugin installs each map to their own event in Claude Code's OpenTelemetry stream. A plugin install and its source are described by `plugin.name`, `marketplace.name`, and `marketplace.is_official` on `plugin_installed`. A server connect or failure is described by `status`, `is_plugin`, `error_code`, and `server_name` (the last needs `OTEL_LOG_TOOL_DETAILS=1`) on `mcp_server_connection`. Use of the `/login` and `/logout` commands is described by `action`, `success`, and `error_category` on the event called `auth`.